**All of our Claude Desktop on third-party (3P) sessions run on a server, and nothing runs on the laptops. Do I still have to set the two telemetry keys?**

Those keys don't apply to your setup. In a deployment that runs every session on a server and none on the device, `disableEssentialTelemetry` (crash, error, and performance reporting) and `disableNonessentialTelemetry` (product analytics) have no role. The app already sends Anthropic no crash, error, or performance reports and no product analytics.

One indirect path exists. Where that server sends Anthropic a usage report and accepts counts from the app, the app gives the server counts of how often it started and failed, and the totals go into the server's report.